Corrections that a user has made during a recent conversation with Claude can be turned into guardrail rules automatically. The user does not have to describe the rule: the conversation is analyzed, and rules are generated from the behaviors that were corrected. In the Hookify plugin from the Claude marketplace, this is triggered by typing `/hookify` with no arguments after it.